`kubernetes/server/chart` and `kubernetes/chart` are the old release's two Helm charts in a Kubernetes redeploy of self-hosted Claude Managed Agents. The server chart is deployed once, from the old archive's top directory:

```bash
helm upgrade cma-server kubernetes/server/chart --namespace cma-server -f cma-server-values.yaml --wait
```

After Helm succeeds, the sandbox chart is deployed for each environment, using that environment's release name, namespace and values file:

```bash
helm upgrade cma kubernetes/chart --namespace cma -f cma-values.yaml --wait
```

With autoscaling, the usual server `helm upgrade` doesn't start stopped servers.